**Splitting costs: big model for answers, small model for the recap**

*Terse question: which field picks the model that condenses old turns during automatic compaction? I want Claude Sonnet 5.5 for replies and Claude Haiku 5.5 for the recap.*

No such field exists. Threshold compaction, the beta Messages API feature that summarizes older context once input tokens reach a trigger, hands the summarizing to whichever model the request specifies. If the request names Claude Sonnet 5.5, then Claude Sonnet 5.5 writes both the summary and the reply. The `compact_20260112` edit gives you no way to route the summary to a second model, whether cheaper or otherwise, so plan on the request's own model doing that work each time a compaction fires.